**Q: Which clouds carry Claude Haiku 4.5? Procurement wants the complete list, not "the big ones."**

There are seven places to run Claude Haiku 4.5:

- Claude API
- Amazon Bedrock
- Amazon Bedrock (bedrock-runtime)
- Claude Platform on AWS
- Claude Models on Google Cloud (Google managed)
- Claude Models on Google Cloud (Anthropic managed)
- Microsoft Foundry

Count them by entry rather than by vendor, since AWS accounts for three of the seven and Google Cloud for two. The model ID is not the same on all of them, so note which exact offering your team picks. Procurement should also know that Claude Haiku 4.5 is a legacy model and that Claude Haiku 5.5 is the current Haiku.